To list the content items in a Zoom Rooms Digital Signage library, retrieve a single item or retrieve a content folder, an app uses the same read scope in all three cases. The granular OAuth scopes reference bundled with the Zoom plugin's oauth skill names it as `zoom_rooms:read:digital_signage_library_contents:admin`, and it also lists `zoom_rooms:read:digital_signage_library_contents:master` for each of those calls.